Claude in Chrome supports web research that ends in a deliverable, a finished piece of work such as a brief. Claude can open ten tabs in the Chrome browser, pull what is on each one, and turn the material into a brief. The user doesn't have to copy and paste anything from the pages. Claude in Chrome also pairs with Claude Cowork, where Claude takes browser results and builds the deliverable.